**Adding up schemas by hand is getting tedious. Is there a proper way to size a Claude request that has tools in it?**

Use token counting. It is the Claude API feature for estimating a request's input tokens, and the estimate includes the request's tools. That matters because a request with tools has several sources of input tokens: the names, descriptions and schemas in the `tools` parameter, `tool_use` and `tool_result` blocks, and a system prompt that the API adds automatically to enable tool use. Anthropic publishes that system prompt's token count for many models, but not for all of them. Token counting also works for the models without a listed count, such as Claude Fable 5.1.